**How many events do I owe a Managed Agents session when a custom tool call pauses and I decide to let it through? Just the approval?**

Two, with your own work in between. In Claude Managed Agents (beta, `managed-agents-2026-04-01`), allowing a paused `agent.custom_tool_use` call only grants permission. It does not execute the tool, which remains your client's job. First post the confirmation to `/v1/sessions/$SESSION_ID/events`:

```json
{ "events": [{ "type": "user.tool_confirmation", "tool_use_id": "sevt_abc123", "result": "allow" }] }
```

Next, run the tool in your code. Then post its output to the same endpoint:

```json
{ "events": [{ "type": "user.custom_tool_result", "custom_tool_use_id": "sevt_abc123", "content": [{ "type": "text", "text": "No linting errors found." }] }] }
```

Base the `allow` on a person's decision or your own rule, and answer `deny` if the run is unattended.